**Q: I assumed that to try another model in Claude Managed Agents I'd have to update the agent and then roll it back. Is there something less invasive?**

Yes. Create the session with the `agent_with_overrides` form of the `agent` parameter. It replaces parts of the agent's configuration for that one session, which suits experiments such as testing a different model or granting an extra tool, and no new agent version is created.

The object has `"type": "agent_with_overrides"` and the agent's `id`. You can add `version` to choose the base version, and leaving it out means latest. Then include any of the five overridable fields: `model`, `system`, `tools`, `mcp_servers` and `skills`. Fields you omit are inherited from the referenced version, and the stored agent stays as it was.